**Every grant from our self-hosted Claude Managed Agents deployment began failing at Keycloak, and nobody touched the realm. The operator says the deployment was upgraded. Could that be related?**

It could. The realm depends on two values inside each workload authorization grant that the deployment signs. The `sub` is stored as **User ID** on the **Identity provider links** tab of each agent's Keycloak user. The `platform` claim is limited to `managed_agents` by the `jwt-claim-enforcer` executor in a client profile.

When either value changes, grants fail until Keycloak matches again. A new `sub` means updating the users' links, and a new `platform` means updating the client profile. Ask the operator whether either one changed, and arrange for the operator to tell you, the Keycloak administrator, before an upgrade.